**A session key bug that can look like a prompt change**

If session keys get mixed up, history from one chat can be sent in another chat's Claude API request. On a short conversation, the preserved thinking diagnosis is then `system_and_tools_changed` (kind `multiple`), the same words used when the system prompt and tools are both re-rendered. The repair is in how sessions are keyed, including any store that multiplexes conversations. Once the conversation is long, the replay of another conversation's block gets its own name: pattern `foreign_prefix`, kind `unrelated`.